How do agents that keep working over long stretches and respond to events become possible, and how do they enter actual finance work? Anthropic and Rogo address both parts together in one session, with Rogo's own use of these agents in real financial workflows as the applied side. That session can be watched on demand under the title "Building Long-Running Agents for Finance with Rogo and Claude".